# Troubleshooting the Meeting Request Extractor listener

These entries apply to the TypeScript example `agent/custom_scripts/listeners/meeting-extractor.ts` in the email agent demo of `anthropics/claude-agent-sdk-demos`. A listener is a script with a `config` and a `handler`. This one has `id: "meeting_extractor"`, `enabled: true` and `event: "email_received"`, so its handler is invoked for each new email.

**No calendar event appears.** This is expected. The listener's description mentions creating calendar events, yet the handler's only actions are these:

```typescript
await context.notify(meetingInfo, {
  priority: "high"
});
await context.addLabel(email.messageId, "meetings");
await context.starEmail(email.messageId);
```

**The subject says "meeting", but nothing happened.** A matching subject only gets the email to `context.callAgent`, which asks Claude for structured details. The handler then runs `if (!details.isMeetingRequest) return;`. When the result says that the email is not a meeting request, the notification, label and star are all skipped.

**The notification has no date, time or location.** The JSON Schema sent with the call declares `required: ["isMeetingRequest"]`. The strings `title`, `date`, `time`, `duration`, `location` and `agenda` and the string array `attendees` are optional and can be missing from the result. The handler drops lines that have no value:

```typescript
const meetingInfo = [
  `📅 Meeting: ${details.title || "Untitled"}`,
  details.date && `Date: ${details.date}`,
  details.time && `Time: ${details.time}`,
  details.location && `Location: ${details.location}`
]
  .filter(Boolean)
  .join("\n");
```

**The alert reads "Meeting: Untitled".** The result contained no title, so the `|| "Untitled"` fallback filled in.

**Attendees, duration and agenda never show up.** The schema defines them, but the array above has no entries for them. Add lines in the same `&&` style to display them.